# Troubleshooting: Office closed or froze while Claude for M365 was working

**Symptom.** On a Windows PC, Excel, PowerPoint, Word or Outlook shut down or stopped responding during a Claude for M365 session. Claude for M365 does its work inside the Office app, so the Windows records for that app are where an administrator looks.

**Crash or hang?** Open Event Viewer, select Windows Logs, then Application. Look near the time of the problem for events from `EXCEL.EXE`, `POWERPNT.EXE`, `WINWORD.EXE` or `OUTLOOK.EXE`.

- Event 1000 is a crash, and the event names the faulting module. Microsoft Learn states: "The Event ID 1000 with the Error level is the actual application crashing event."
- Event 1002 is read as a hang. This meaning has weaker backing: it comes from a community answer on Microsoft Q&A, and Microsoft has no official page that names event 1002.

**Find the report.** Windows Error Reporting (WER) keeps a report for each crash or hang, in one of two places.

| Scope | WER folder | Basis for the location |
| - | - | - |
| Whole machine | `%ProgramData%\Microsoft\Windows\WER` | Microsoft Learn page on failover cluster troubleshooting |
| Signed-in user | `%localAppData%\Microsoft\Windows\WER` | Archived Microsoft Learn blog post, which says reports are "usually" saved there |

The folders to open are the `ReportArchive` subfolders:

```text
%LOCALAPPDATA%\Microsoft\Windows\WER\ReportArchive
C:\ProgramData\Microsoft\Windows\WER\ReportArchive
```

If one folder has no report for the time in question, check the other.